Ben's sales call included two people from the customer, one of them new to him, plus his own manager and an engineer from his team. He wants the meeting recorded against the right people.

After a call, the call-prep skill in the Common Room plugin for Claude matches attendees to records. Claude looks up each external attendee by email with the tool `commonroom_list_objects`. For anyone not found, such as the new person on Ben's call, Claude offers to save them with `commonroom_create_object`. It is an offer, since the skill writes nothing without the seller's approval.

The matching covers external attendees only. The skill tells Claude never to log activities on teammates, so Ben's manager and engineer get no activity entries from this call.